**Is output from the application's own slow job safe to promote?**

No output earns that. A job's final report is as untrusted as the first answer to the call, and so is whatever other tools return during the wait. Placing any of it in a `system` prompt or a plain user `text` block is the wrong move. Keeping it contained reduces the chance of successful prompt injection, although some risk stays. The container to use with async tools on the Claude Messages API is the `tool_result` block.